# `except` versus `only` in the web_fetch `url_sources` of `anthropic_beta_agent`

The `anthropic_beta_agent` data source in the Anthropic Terraform provider (public beta) reads a Claude Managed Agents agent. Its path `tools.agent_toolset_20260401.configs.web_fetch.url_sources` describes which sources supply URLs that the agent's web_fetch tool may fetch. Inside it, both `client_tool_results` and `server_tool_results` have an `except` attribute and an `only` attribute. Each holds a list called `tools`, and the two lists have opposite meanings.

| | `except.tools` | `only.tools` |
|---|---|---|
| What the list names | The tools whose results do not contribute | The tools whose results contribute |
| Number of entries | Between 1 and 128 | Between 1 and 128 |
| Names | Each entry has a different name | Each entry has a different name |
| Empty list | Rejected | Rejected |
| What to use instead of an empty list | "all", to leave out no tool's results | "none", to allow no tool's results |

An `except` list works by exclusion and an `only` list by inclusion. The last row follows from that difference. An exclusion list with nothing in it would leave out no tool, which is the meaning that "all" expresses. An inclusion list with nothing in it would admit no tool, which is the meaning that "none" expresses.

Entries in the two lists have the same form. Each entry has one read-only String attribute, `name`, holding the name of the tool. The comparison of names is exact, so upper and lower case letters count as different characters: `web_search` and `Web_Search` are two separate names.